**Q: I'm new to coding agents. Is it worth preparing a repository before letting one loose in it, and what would that preparation even look like?**

DoorDash's co-founder Andy Fang told Boris Cherny, the creator of Claude Code, that it pays off to invest upfront in making a codebase agent-friendly. His example came from one of DoorDash's successful efforts. The tech lead wrote down the architectural principles he cared about for a particular codebase, a couple dozen of them and maybe 50-plus by Fang's estimate. He put them in markdown files inside the GitHub repository so that they could be referenced while the agent was coding. Fang said the result "actually was super helpful."